Two separate problems rule out reusing files from some compromised MCP tunnels in Claude Enterprise. One is a leftover secret: a Docker Compose `.env` can still contain the old token or key, which calls for a new directory. The other is compatibility: the values and images of the research preview's Helm chart 2 are refused by chart 3, which calls for a new `values.yaml`. Both apply when the old tunnel's banner read "This is a beta tunnel."